Project leads at a construction company have built interactive dashboards with Claude, and these keep pulling from the leads' connected tools. The administrator wants the dashboards to stay openable while those outside calls stop.

Claude Desktop on 3P (third-party mode) has a boolean key for exactly this: `artifactsConnectorsEnabled`, shown as "Allow artifact connectors" and available since version 19.9903.0. It lets artifacts call users' connectors. With it off, an artifact still opens, and those calls fail:

```json
{
  "artifactsConnectorsEnabled": false
}
```

On a device, the setting covers every live artifact, which is the name for such interactive pages, so all of the dashboards are affected. Should the administrator later decide that the pages should not open at all, `liveArtifactsEnabled` is the key that stops live artifacts altogether.